**`plugin_name_taken`, `skill_name_taken` and `registration_pending`**

`plugin_name_taken` and `skill_name_taken` are values of `error.details.error_code` that Create Plugin (`POST /v1/organizations/plugins`, Claude Enterprise only) returns with HTTP 409. The first means the name is already taken within the marketplace. The second applies to a Plugin going into the organization's library marketplace when one of its skills has the name of an organization skill the API does not list. `registration_pending` comes with HTTP 503: the Plugin and version were stored but are not yet usable in claude.ai. Do not retry the create; create a version on the stored Plugin.